Stored as text, never as a formula: that is how a value drawn from third-party material is handled in a spreadsheet conversion under Anthropic's advisor plugin. The same kind of value gets escaped if it lands in a table cell. Both practices come from the untrusted-content rule written into the agents of Claude for Financial Advisors, which read material like prospect statements, client emails, CRM notes and testimonials.